**Showing staff what a session has cost so far**

Priya runs IT for an architecture firm that deploys Claude Desktop on third-party (3P). Partners keep asking what each conversation costs, and she wants the figure visible while people work.

The status line fits. It is one line of text above the message box, printed by a program she installs and names in the `sessionStatusLine` key (Claude Desktop 4.4212.0 or later). The program receives one line of JSON on standard input, and `cost.total_cost_usd` holds the session's estimated cost so far:

```json
"cost":{"total_cost_usd":1.24}
```

The value is a number in US dollars with up to six decimal places and no exponent. Claude Desktop sends it only while `inferenceModelPricingEnabled` is on and the session has an estimate. Priya tells the partners that the figure is for display only and can differ from the provider's bill.